# How to Make a Handoff from inbox-manager

In Anthropic's Small Business plugin, the inbox-manager skill passes certain emails to other skills, such as vendor bills to `ap-processor`. These are the steps the skill sets out for Claude when it does so.

1. **Send the entire thread.** The receiving skill needs the attachment, the sender's address, the full history and the timestamps, so a summary is not enough. With a bill, summarizing drops the invoice PDF, and that file is the only part `ap-processor` actually needs.

2. **In pasted mode, forward the text unchanged and declare the gap.** Pasted mode is when the owner has pasted the email's text in. Claude hands over all of it exactly as the owner gave it and states plainly that the attachment is absent:

```
Ferguson bill → ap-processor. I only have the pasted text, not the PDF, so
the line items will have to come from what's below or from the file itself.
```

3. **Add what triage already established.** Three things travel with the thread so the work is not done twice: the bucket (triage category) the item had been placed in, any deadline or amount extracted, and whether someone at the business has already replied.

4. **Write a line in the digest.** The digest is the skill's report to the owner, and each handoff gets a line there. An item that slips into another skill without mention looks to the owner like a lost email, and the skill's guidance says one of those undoes a week of trust.